# Comparing the auth and header types of Claude Tag Bundle credentials

The Bundle credential endpoints for Claude Tag, in Anthropic's beta organization API, define three union types for authentication and two object types for headers. A union is a type whose value takes one of several listed forms.

**`BetaClaudeTagBundleCredentialAuth`** is the widest. It describes how a credential authenticates and has 11 listed forms, among them `BetaClaudeTagBundleCredentialBearerAuth`, `BetaClaudeTagBundleCredentialBasicAuth` and `BetaClaudeTagBundleCredentialAnthropicOIDCAuth`. A response can also contain a form that is not listed.

**`BetaClaudeTagBundleCredentialAuthParam`** describes how the credential authenticates together with its secret. Its four forms are `BetaClaudeTagBundleCredentialBearerAuthParam`, `BetaClaudeTagBundleCredentialBasicAuthParam`, `BetaClaudeTagBundleCredentialGCPServiceAccountKeyAuthParam` and `BetaClaudeTagBundleCredentialOAuth2JWTBearerAuthParam`.

**`BetaClaudeTagBundleCredentialAuthUpdate`** also describes how the credential authenticates and also has four forms. It shares the first two with the previous union, `BetaClaudeTagBundleCredentialBearerAuthParam` and `BetaClaudeTagBundleCredentialBasicAuthParam`. Its remaining two are different: `BetaClaudeTagBundleCredentialGCPServiceAccountKeyAuthUpdate` and `BetaClaudeTagBundleCredentialOAuth2JWTBearerAuthUpdate`.

The two header types differ by one field. `BetaClaudeTagBundleCredentialHeaderParam` defines a header for a credential to send and has two string fields:

- `name` is an HTTP header name, limited to 128 bytes.
- `value` is the whole value of the header, with any scheme included, as in `Bearer sk_...`. Its limit is 8,192 bytes, and it is never returned.

`BetaClaudeTagBundleCredentialHeader` describes a header that a credential sends and has the single field `name`.